Before a model upgrade, the lead of a tax-calculator team asks whether the reasoning allowance that the app attaches to every Claude request will keep working. The honest answer is that it depends on both the model and the platform.

That allowance is extended thinking, set on the Messages API with `thinking.type: "enabled"` and a token budget in `budget_tokens`. Only select models support it, and each supported pairing of model and platform is marked either available or deprecated. On the Claude API, for example, Claude Haiku 4.5 is available and Claude Sonnet 4.6 is deprecated. Claude 4.7 and later models reject the setting with a 400 error.

The team should check each model and platform it uses. Extended thinking is a legacy feature overall, and the recommended alternative is adaptive thinking: remove the budget, set the type to `"adaptive"`, and pick an effort level.